An agent sometimes has to act when nobody has asked it anything: an email lands, someone pushes to a repository, or production has an incident. The Model Context Protocol is request-driven, meaning that a user or a model asks and a server answers. The official extension for the unprompted case is MCP Events (in Beta), identified as `io.modelcontextprotocol/events`. A client uses it to subscribe, with arguments, to such upstream events so that the agent responds even with no user around.